Before writing her own logic for requesting renewable logins, Mei wants working examples to copy and a way to validate the result. She builds Model Context Protocol (MCP) clients in both TypeScript and Python.

MCP SEP-2207 (OIDC-Flavored Refresh Token Guidance, created 2026-02-04, Final) stated that reference implementations would be provided in the official MCP SDKs. It listed four items. The TypeScript SDK and the Python SDK would each get client-side handling of `offline_access`, the scope that explicitly requests a refresh token. An Authorization Server example would demonstrate client capability checking. A client conformance test would allow easy validation of SDK implementations.

The SEP said that links would be added once it was accepted, and its text includes none. Mei should look in the official SDKs to see what is available, and consult the current MCP specification, because the SEP is a historical record.